**Deciding what a dental reminder may say**

Hannah manages a dental practice and is working with a developer on reminder texts that Claude writes through Claude Platform. She wants the date and time in every message, but she doesn't want the procedure mentioned or any tips on preparing for the visit.

Rules like these belong in the constraints part of the prompt. Constraints tell Claude what the reply must stick to or leave out. For an appointment reminder, they answer the questions a new colleague would ask: "Should it name the treatment? Should it give advice?"

The developer writes them as instructions, with reasons attached:

```
Don't name the treatment, because other people can see the text on a
locked phone. Don't give advice about the visit, because advice should
come from the dentist.
```